One choice made while deploying Claude in Microsoft Foundry cannot be changed afterward, and it ends up in every API call. Leave it at the default and your requests carry the model ID, such as `model="claude-opus-5-6"` for Claude Opus 5.6. Customize it and your requests carry the custom value instead, such as `model="my-claude-deployment"`. That permanent value, passed as the `model` parameter, is the deployment name.